A drone manufacturer is building a coding helper for customers who use its flight-control API. Worried about token use, the developer boiled the full API reference down to two pages, and now the helper lacks details on less common calls.

The trimming is unnecessary with an Agent Skill, a directory containing a `SKILL.md` file and any number of supporting files. Reference files, data and documentation bundled in a Skill consume no context tokens until Claude actually reads them. Complete API docs, extensive examples and large datasets can all be included.

The developer can restore the full reference, add the sample programs, place them in descriptively named files such as `reference/camera_control.md`, and point to them from `SKILL.md`. Claude opens a file when a task needs it, and the token cost arrives at that moment. `SKILL.md` itself should stay concise, because once loaded it competes with conversation history.